A science journalist spots that well-known cancer antibodies scored poorly in a published computational test and considers writing that the drugs bind worse than assumed. That reading would be wrong. The test is the PD-L1 back-test for Binder Gauntlet in Anthropic's life-sciences repository, where a screen of three structure predictors missed KN035 and the variable regions (Fvs) of atezolizumab and durvalumab. The back-tests page calls this a blind spot of the screen for antibody-loop interfaces and "not news about the antibodies." It describes the blind spot as patchy rather than uniform, because the Fvs of avelumab and BMS-936559, built the same way from structure entries of the same period, were found. The journalist cannot report a cause either: nothing at sequence level in the test explained which Fvs were found.